**I've built a lot of decks, and my worry with AI slide tools is that they ignore the template we already use. Does Claude in PowerPoint work with ours?**

Claude for PowerPoint uses your existing templates. It is the PowerPoint add-in within Claude for M365, the set of Claude-powered add-ins for Microsoft 365 apps, and it does three things with slides: it reads them, edits them, and generates new ones. You can have it read the deck you have open, revise slides that are already there, or produce additional slides on the template you already work with, all from inside PowerPoint.